**The "Model" item of the claude-code-playground entry template**

"Model" is the first item under "How it was built" in the entry README template of anthropics/claude-code-playground, the repository where the Anthropic DevRel team shares Claude Code setups, skills and demos. It requires the author to list the publicly available model(s) used, by public name. A condition comes with it: "Anything built before a launch must be re-run on the public model before it lands here."